**Where do I type `/web-setup`?**

*Newbie question. I'm trying to hook up GitHub for Claude Code cloud sessions, and I typed `/web-setup` straight into my terminal like any other command. It didn't work.*

`/web-setup` is a command of the Claude Code CLI, so your shell is the wrong place for it. Start Claude Code first from the shell:

```bash
claude
```

Once Claude Code is running, enter the command at its prompt:

```text
/web-setup
```

GitHub CLI commands such as `gh auth login` are the ones that belong in the shell. On Team and Enterprise plans, `/web-setup` is hidden until an Owner turns on Quick setup.